The Claude Academy enrollments endpoint of the Admin API lists members' records in Anthropic's courses on using Claude, for Claude Enterprise organizations. It fits three jobs: showing completed Claude Academy courses in a learning management system, matching completed courses against your own list of teams or departments, and recognizing members who earn a badge. When the goal is only to view the organization's report and no code is wanted, Org reports in Claude Academy is the option to use.